Marta, a technical writer, heard that IT had changed the standard model. Yet her handbook project and her Code folder still open on the model she used before, and a coworker still sees `claude-smart`.

Claude Desktop on third-party (3P) 20.12914.0 or later leaves these choices alone when an administrator puts a new model first in `inferenceModels`. A model with an organization's own name stays selected for whoever picked it, whether it is a gateway alias like `claude-smart` or an application inference profile. Projects and Code folders keep their memory too: new work starts on whichever model the user last selected on the project's page or in that folder. A model saved for new projects under **Settings** is also untouched. To use the new default in her handbook project, Marta selects it on that project's page.